# Troubleshooting: a removed member still appears in your Claude organization

**Symptom.** You offboarded someone to end their sign-ins, including the Claude Code sign-ins that Claude Desktop's SSH sessions use on remote machines, but they still show up on the **Members** page under **Organization settings** at claude.ai.

**Was the removal made in the right place?** Removing a member on the **Members** page offboards them. If your identity provider manages membership through SCIM, the removal belongs in the identity provider: delete or deactivate the person, or take them out of every group mapped to a role. Selecting **Sign out everywhere** alone isn't a removal. It ends all of the person's sign-ins to the organization, remote machines included, and leaves them a member.

**Has the change arrived?** After a removal, sign-ins normally end within a few minutes. Under SCIM, that wait begins only once the identity provider has sent the change.

**Did you search for the right address?** If the person's email address was changed in the identity provider at some earlier point, check the **Members** page for the old address as well as the current one.

**Fix for a member who is still listed:**

1. Open the menu on their row and select **Sign out everywhere**, which ends their sign-ins.
2. With SCIM, ask an Owner to select **Check for updates** under **Directory sync** on the **Members** page, then **Sync** in the dialog.
3. Let any sync finish and look at the **Members** page again. If the person remains, contact Anthropic support.